**Q: In the MCP Inspector's Server Settings, what values does Protocol Era take? And can I stop the Inspector from attaching a log level to every request?**

**Protocol Era** accepts three values: `legacy`, `auto` and `modern`. It is a per-server setting, opened from the server's row on the Servers screen of the web client.

For the second part, use **Log Level per Request** in the same dialog. It sets the log level that a modern-era connection stamps on each outgoing request by default. Choosing `off` opts out of the stamping. The setting is defined for modern-era connections, so check which era your connection uses when you change it.